A proposal, in a Claude API cost-optimization pass run with `/claude-api cost-optimize`, is a change that is written up but not applied and measured. A change stays in this state in two situations: the user did not approve the measurement runs, or it is a tradeoff lever (budgets, effort, model choice or a multi-model architecture) that still needs an eval. Each proposal carries its expected savings and its published quality cost.